**Stuck on an old SDK: any other way to get the agent's output files?**

*We can't upgrade this week, so listing files by session isn't available to us. The Managed Agents run produced a few text reports I need today.*

A fallback exists for when the Files API's `scope_id` filter is unavailable, whether from an older SDK or an endpoint error. Send the Claude Managed Agents (beta) session a follow-up `user.message` asking the agent to `read` each file under `/mnt/session/outputs/` and return the contents. The file bodies stream back as `agent.message` text.

It works for text files only, and it costs output tokens. Use it to get unblocked, then make `scope_id` listing your primary path once you're on `@anthropic-ai/sdk` >= 0.88.0 (TypeScript) or `anthropic` >= 0.92.0 (Python).